Ravi works at an insurance firm whose platform team publishes an internal catalog of Claude Code add-ons. Because it has the company's approval, he describes it in an onboarding note as "the official marketplace." A colleague tells him the wording will confuse people.

The colleague is right. Claude Code sorts plugin marketplaces, the catalogs that list plugins and where to fetch them, by name. Official means one of Anthropic's official names, such as `claude-plugins-official`. Community means one of Anthropic's community names, such as `claude-community`. Every marketplace with neither kind of name is third-party.

That covers a marketplace published by Ravi's own organization, and equally one a coworker puts together. His note should call the internal catalog a third-party marketplace and mention that its plugins, like any others, can run code with the user's privileges.